Unsubscribing one person and silencing everyone are different edits in self-hosted Claude Managed Agents. The emails in question come from risk detection and report new high-risk sessions or a paused agent. For one person, an administrator deletes that address from `mail.recipients` and then applies the change. For everyone, the `mail` section itself has to be removed from the server's settings file. Deleting every address while keeping the list is a mistake, since an empty list prevents the server from starting.